The Claude Academy course "Claude on Google Cloud" names its audience as developers who want to add AI features to their apps. It teaches them to work with Anthropic models through Google Cloud's Agent Platform. Because the material is meant for people who write code, proficiency in Python programming is among the course's prerequisites.